**From an internal system to a per-project cost report**

Labeling claude.ai projects from an internal system and then reporting on those labels takes two Claude Platform APIs, both updated on December 10, 2026. The reporting half, usage and cost split by project or by tag, went to the Usage and Cost Analytics API as a beta limited to Claude Enterprise organizations that have access to project tags. The labeling half covers reading tag keys, extending a key's list of values, and applying tags to projects. That part is the Admin API for project tags, also a Claude Enterprise beta.